"How Warp builds self improving agents on Claude" includes live demos of agents that Warp uses. Among them are Warp's PR (pull request) review agent and a social listening bot, which Warp uses to bring agentic workflows into community management. The webinar is available on demand at claude.com and features Warp founder and CEO Zach Lloyd alongside Anthropic speakers.